An audiobook studio's agent starts a lengthy file conversion, reports that it has begun, and waits for the producer's next message. Producers often return after a coffee break. On release 0.15.0 the conversion was still going by then, and the studio wants that to hold after upgrading its Kubernetes deployment.

Self-hosted Claude Managed Agents releases after 0.15.0 shorten the idle default. On Kubernetes, an idle sandbox ends after about 5 minutes, and the processes that agents left running end with it.

The setting that controls this is `sandbox.idleTimeout`. Setting it to `30m` restores the old default. The value goes in every sandbox values file, such as `cma-values.yaml`, so the studio edits each copy that it prepared for the new release.